**JSON text to model object after streaming Claude in PHP**

*Newcomer's question:* My streamed reply from the Anthropic PHP SDK finished, and the text block holds JSON that matches my `Person` class, a `StructuredOutputModel`. How do I turn that string into an actual `Person`?

*Answer:* Decode the string, then hand the result to the class's static `fromArray` method. With `$block` as the text block of the message that `MessageAccumulator` assembled from the stream's events:

```php
$person = Person::fromArray(json_decode($block->text, true));
```

The second argument, `true`, makes PHP's `json_decode` return an associative array, which is then passed to `fromArray`. This manual step is needed because `parsedOutput()` is `null` on an accumulated message. Check `$accumulator->isComplete()` before reading the message, so that a stream that ended early is caught first.